`content` is the required argument of the `anthropic_beta_memory` Terraform resource that carries the memory's text, encoded as UTF-8. A memory is a text document at a path inside a memory store. The text can be at most 100 kB, which the Anthropic Terraform provider's documentation spells out as 102,400 bytes. An empty string is accepted and produces an empty memory:

```terraform
content = ""
```